**Discord or GitHub for MCP group talk? And how fast will anyone reply?**

Both, for different purposes. SEP-2149 (Final, created 2025-01-15) gives all Model Context Protocol groups two channels. A Discord channel named `#{name}-wg` for a Working Group or `#{name}-ig` for an Interest Group, with the group's name filled in, handles quick questions and coordination, and replies there are best effort. GitHub Discussions is for long-form technical discussion and is triaged weekly.

A group can also set up its own discussion category in GitHub Discussions alongside Discord. Its Leads are granted the roles they need to manage and moderate those discussions. Take a scheduling question to Discord and a detailed design argument to GitHub.